# The Data Plugin for Claude: An Overview

Data is a plugin listed in the Claude plugin marketplace at claude.com/marketplace/plugins/data. Its listing describes it as transforming Claude into "a data analyst collaborator." Four kinds of work are bundled into the one plugin: exploring datasets, writing optimized SQL for any dialect, building publication-quality visualizations and creating interactive dashboards. SQL is the query language of relational databases, and a dialect is the variant of SQL that a particular database system accepts.

## Two ways to supply data

The first way is to connect a data warehouse, meaning a central database that holds data for analysis. The plugin names Snowflake, Databricks and BigQuery, and it also accepts any SQL-compatible database. Once the connection exists, Claude queries the warehouse directly, explores its schemas (the structure of its tables and columns) and iterates on analyses end-to-end.

The second way needs no connection. A user pastes SQL results into the conversation or uploads CSV or Excel files, and Claude analyzes that material.

## What the plugin covers

According to the listing, the Data plugin covers four areas of practice:

1. SQL best practices across dialects
2. Statistical analysis
3. Data profiling, which examines the shape and quality of a dataset
4. Pre-delivery validation, which checks an analysis before others receive it

These areas serve a purpose that the listing states in its summary: to "turn raw data into clear stories for stakeholders," the people who receive the results of an analysis.